**Q: Every message I send through the Managed Agents TypeScript MCP server kicks off a brand-new session. I figure the server keeps no state, so it's the Claude I'm chatting with that's dropping the session ID?**

That's the cause. The server in anthropics/claude-quickstarts (`managed-agents/mcp-server-typescript`) is stateless: `create_session` returns a `session_id`, and the frontend Claude has to pass it to every later call. A new session on each turn means that Claude isn't threading `session_id` between calls.

The quickstart's fix is to tighten the Project instructions. Its recommended relay instructions run `create_session` on the first user turn and then say: "On later turns: `send_message` → `wait_for_idle`."